**Copying old chats on move day**

It's migration morning for Ingrid, a product researcher. She has signed in to Claude Desktop on 3P, which runs on her company's third-party provider, and none of her Claude Enterprise conversations are there. With import turned on by her admins, the import wizard copies them:

1. Go to Settings > Import & export and click "Import…".
2. Click "Sign in to claude.ai…", choose the work organization in the browser, and click "Authorize."
3. Return to Claude Desktop and click "Fetch export," then "Continue."
4. In the Cowork & Code step, choose how far back to include local sessions, or skip it. This step is unavailable if import is limited to specific organizations.
5. Click "Import" in the Review step.
6. If a Duplicates step appears, choose "Merge into existing" or "Keep separate" for each project.